`previous_status` and `review_date` are two fields that can be absent from an `org_security_control_attestation_updated` activity in the Activity Feed of Anthropic's Compliance API. `previous_status` holds the Security posture attestation's value before the change: `completed`, `accepted_risk`, or `control_failed`. It is left out when `action` is `attested`. `review_date` gives the UTC day, as an ISO 8601 date, on which the attestation is due to end. It is left out if the attestation was saved with no end date or was cleared.